A description is mandatory for feedback about the TRES Finance plugin for Claude Code, so an empty one means the user is asked again. Cancelling at the preview ends the flow with the message "No problem — feedback was not submitted". A failure of the TRES MCP tool `get_viewer`, which identifies who is submitting, does not halt anything: the flow goes on with "Unknown org" as the submitter. These three responses are set out for Claude in the error-handling table of the `tres-request-skill-update` skill.